**What the `slws_` prefix marks**

An identifier starting with `slws_` identifies a workspace in the Slack workspace resource of the public beta Anthropic Terraform provider. The value is held in `slack_workspace_id`, a string that is read-only. That string is the sole attribute of the `slack_workspace` source, which the `anthropic_beta_claude_tag_slack_workspace` resource nests within its per-setting `sources` entries for the model, the instructions and the guest policy:

```text
sources.model.slack_workspace
sources.instructions.slack_workspace
sources.guest_policy.slack_workspace
```